**A firm letter that leaves room to talk**

Some rights holders want a cease-and-desist letter that states consequences plainly, avoids theatrics, and keeps discussion possible if the other side replies. Anthropic's `/ip-legal:cease-desist` skill pairs that firm but professional tone with a standard deadline of 14–30 days. The skill, which lives in the ip-legal plugin of the claude-for-legal repository, uses this calibration in send mode when the enforcement posture in effect is "measured".